**Q: If a session summary runs too long, how should Claude decide what to cut first?**

The session memory prompt in the Claude Cookbook recipe "Session memory compaction" sets both a size cap and a ranking. Each of the summary's six sections stays under 500 words, and older content is condensed to make room for recent content. When details have to go, the prompt gives this order for keeping them:

```
- Keep each section under 500 words; condense older content to make room for recent
- If you must cut details, preserve: user corrections > errors > active work > completed work
```

User corrections rank highest, followed by errors and then active work. Of those four, completed work is the first to lose detail. The 500-word figure applies per section, not to the whole summary.